Every row in a real-estate listing writer's history table has a valid ID and a blank description. The backend saves the first object it receives from Claude's stream, because that object looks like a complete reply.

That first event of a streamed Claude Messages API response is `message_start`, and its message is not yet filled in:

```sse
event: message_start
data: {"type": "message_start", "message": {"id": "msg_01...", "type": "message", "role": "assistant", "content": [], "model": "claude-opus-5-6", "stop_reason": null, "stop_sequence": null}}
```

The `id`, `"type": "message"`, `"role": "assistant"` and `model` fields are set. The `content` array is empty, and both `stop_reason` and `stop_sequence` are `null`. The description text comes afterward in content block events, and the stop reason comes in `message_delta`. The backend can record `id` and `model` right away and write the rest later. In the Python SDK, `stream.get_final_message()` returns the complete `Message` object instead.